The Claude Max plan costs $100 per month. That price applies only to web subscriptions; mobile pricing may vary depending on the app platform. Max is currently available as a monthly subscription only, so there is no annual billing option for it. Anthropic may change prices and plans at its discretion.